The Models API is the part of Claude Platform that lets a program query a model's limits and capabilities. It can be used for Claude Opus 5.5, which is identified on the Claude API as `claude-opus-5-5`. An application can therefore look up what Claude Opus 5.5 supports programmatically and avoid copying the values by hand.